**Writing rules for a Slack policy checker**

An organization keeps a list of approved Slack channels and forbids the `allow` guest policy. That translates into two rules: report any channel where Claude is turned on but which isn't approved, and report any guest policy of `allow`. Applying rules like these is the flagging step that ends a Claude Tag audit, after data is gathered from the Claude Tag API and claude.ai. Only Claude Enterprise organizations have access to that API, which is a beta.